# Code review: a provisioning script for RBAC Groups

The script under review creates a role-based access control (RBAC) group through the Claude API's beta endpoint `POST /v1/organizations/rbac_groups`, which only Claude Enterprise organizations can use.

```bash
# Runs on every deploy. Safe to repeat: a duplicate name will be rejected.
curl https://api.anthropic.com/v1/organizations/rbac_groups \
    -H 'Content-Type: application/json' \
    -H 'anthropic-version: 2026-10-21' \
    -H "Authorization: Bearer $ANTHROPIC_API_KEY" \
    -d '{"name": "Engineering"}'
```

**Request shape: approved.** The URL, the JSON body containing `name`, and the Bearer token taken from `$ANTHROPIC_API_KEY` are all correct for creating a group with curl.

**Version header: approved.** A teammate asked whether the `anthropic-version` line is mandatory. It is not, because this endpoint defines the header as an optional string. Sending `2026-10-21` matches the example request in the Claude API reference, so the line can stay.

**The comment: must change.** It assumes that the API rejects repeated names, and that assumption is false. Group names are not uniqueness-enforced, which means nothing in the API blocks a second group called `Engineering`. Running this on every deploy risks a pile of identically named groups. Record that the group was created and skip the call on later runs.

**Error handling: missing.** The script never inspects the outcome. This endpoint can answer with HTTP 403 and the code `sandbox_egress_restricted`, which is found at `error.details.error_code` in the response body. General HTTP errors of the Claude API are possible too. Capture the status and body, and log the error code when one is present.